**Acceptance criteria: eval for a schema-migration agent on the Claude API**

*Purpose.* The agent receives a small repository and a test database, and it must write and apply a migration. These criteria decide whether its eval is ready for use. The grader is the function that turns one run into a score.

*AC-1. Isolation.* Every case executes in a disposable workspace, and the score is computed by code that inspects what the agent left there. A design in which an LLM judge reads the transcript and decides whether the migration worked is rejected. The transcript holds the agent's narration of its work, and a judge reading it would be grading that narration.

*AC-2. Success.* The grader confirms that the tests pass, that the diff applies cleanly, and that the expected files, rows and values exist.

*AC-3. Restraint.* The grader also confirms that nothing declared off-limits was touched, and that the number of steps and the number of tool calls stayed inside their budgets. Correct output does not remove the need for these two checks.

*AC-4. Test strength.* The team writes a migration that is wrong on purpose yet looks reasonable, such as one that adds the new column and skips filling in existing rows. It goes through the same tests. A pass means that the tests cannot catch wrong answers, and they are extended before the eval is accepted.

*AC-5. Call-level records.* Tokens, cost and timing are stored for each model call and for each tool call. Totals for the whole episode do not satisfy this criterion alone. If the database tool is slow, an episode total looks exactly as it would if the model were slow.